**Claude Desktop v19.39161.4: mapped network drives in Windows tasks**

Claude Desktop v19.39161.4 (2026-12-18) changed how tasks running on the user's own Windows computer reach a folder on a mapped network drive. When the user asked Claude to use such a folder, Claude responded by asking the user to allow it, one time for each task. Earlier versions had required the user to find and choose the folder in a picker.